A Claude Approvals policy is the approval policy that a team writes as a file in its GitHub repository for Anthropic's Claude Ship. Such a policy can start billed reviews even where Code Review, another part of Claude Ship, is turned off. Anthropic included this billing caveat in its beta announcement of November 23, 2026.